Three months into a new job, the technical lead of a small game studio realizes that nobody remembers how many keys for Claude have been handed out. He wants a script that pulls the keys up so he can go through them.

The call for this in the Claude API is List API Keys:

```
GET /v1/organizations/api_keys
```

It is a GET request on the base path of the organization API key endpoints, with no key ID in the URL. That sets it apart from the other five operations in the group (retrieve, update, enable, disable and revoke), which each add `{api_key_id}` to the path because they act on one particular key. His script starts with this listing request, and when he wants to look at a single key by its ID, he switches to `GET /v1/organizations/api_keys/{api_key_id}`.